**If we grade an adverse event "severe" using the example scale in the clinical-trial-protocol skill's NIH/FDA template, that automatically makes it a serious adverse event, right?**

No. The example severity text in the template from Anthropic's clinical-trial-protocol skill says explicitly that "severe" does not necessarily equate to "serious". "Severe" is the top grade of the Mild, Moderate, Severe scale and describes events that interrupt a participant's usual daily activity and may need systemic drug therapy or other treatment. "Serious" is defined separately in section 8.3.2 of the template, whose example text relies on outcomes such as death, a life-threatening event, or inpatient hospitalization.